A farm cooperative's bookkeeper approved a crop-advisory app last year and retires on Friday. The app's developer had planned to ask for a fresh approval from her successor, and separately needs the cooperative to grant different permissions next month.

The retirement needs no action. In Linked billing, the beta Claude Platform feature in which a customer's Claude organization pays for an app's usage, the connection belongs to the customer's whole Claude organization, not to the person who approved it. It stays when that person leaves.

The permission change works through another approval. When the customer approves again with other scopes (the permissions granted to the app), a new connection replaces the old one and the customer stays linked. Anthropic sends no email for this replacement, so any confirmation has to come from the app.